**Q: Scheduled Cowork tasks cap out at 100 turns, so a runaway loop can't cost us much on our provider, right?**

That cap is outdated. Claude Desktop v6.28899.2 (2026-11-19) changed scheduled Cowork tasks in third-party deployments to stop at 10,000 turns instead of 100, so that long tasks could finish. The side effect is that a task stuck in a loop can use far more tokens on your provider than before.

To stop such a task, use `inferenceMaxTokensPerWindow` together with `inferenceTokenWindowHours`. That limit has a gap to plan around: cached tokens don't count toward it.